**The Messages API requirement for Claude Desktop on 3P gateways**

The Messages API is the request interface that an LLM gateway has to implement when it serves Claude Desktop on 3P (third-party). This requirement affects every session, unlike narrower requirements that touch only certain models or features. Sessions in the Claude and Code tabs run on Claude Code, which sends its requests to the gateway. When a gateway forwards to a provider with a different request format, such as Amazon Bedrock, the place to start is the guidance titled "Format mismatch with the upstream."